Yuki, an IT administrator at a language school, mistyped a new teacher's address when inviting her to the school's Anthropic organization. She wants to cancel that outstanding invitation by API and wonders how to say which one she means. Her first draft of the request puts the wrong email address into the URL.

The Claude API's Delete Invite endpoint, a beta organization endpoint that deletes a pending invite, identifies its target differently. It takes a single path parameter, meaning a value placed inside the URL itself. That parameter is `invite_id`, a string holding the ID of the Invite to delete. The route is `DELETE /v1/organizations/invites/{invite_id}`.

Yuki replaces the email address with the invite's ID, which looks like `invite_015gWxCN9Hfg2QhZwTK7Mdeu`:

```
DELETE /v1/organizations/invites/invite_015gWxCN9Hfg2QhZwTK7Mdeu
```